Uncommitted edits and untracked files need handling before a vulnerability scan in Claude Code when patches are the eventual goal. One option is to commit everything. The other is to run `git stash -u` in your shell and keep the work stashed for the duration of the scan. Either route gives you the clean working tree that is the first step of scanning and fixing a codebase with the Claude Security plugin.